**Is `anthropic-version` mandatory when revoking an API key through the Claude API? I've been treating it as required.**

For this endpoint it is optional. Revoke API Key, the beta organization endpoint at `POST /v1/organizations/api_keys/{api_key_id}/revoke`, accepts `anthropic-version` as an optional header whose value is a string. You can still send it, and the Claude API reference's curl example does, with the value `2026-10-21`:

```bash
curl https://api.anthropic.com/v1/organizations/api_keys/$API_KEY_ID/revoke \
    -X POST \
    -H 'Content-Length: 0' \
    -H 'anthropic-version: 2026-10-21' \
    -H "Authorization: Bearer $ANTHROPIC_API_KEY"
```

Running that command turns off the key whose ID is in `$API_KEY_ID` for good.